Counting `user` messages to measure how often people wrote to Claude in a cloud Cowork session can give a wrong total, because some of those messages may not come from a person. Assuming the record shows everything Claude was sent is also a mistake, as not every received message is included. Both limits apply to remote session transcripts in Anthropic's Compliance API.